Owners and Primary Owners of an Enterprise organization are the people who can switch on, and afterward manage, the policy check that sends each prompt to the organization's own server for an allow or deny answer. A compliance team that wants this check running in Claude, Claude Code, or Cowork should go to an Owner or Primary Owner and ask for inference hooks.